`allowedProviders`, the managed Claude Code setting (v2.1.285 or later) that lists the services a machine may reach Claude through, can be delivered in more than one way. A list set by the machine's own admin sources, meaning MDM policies and managed settings files, keeps applying when server-managed settings also deliver one. A session may then use only the providers on both lists. A server-managed list can narrow what the machine allows but never widen it. Delivered through server-managed settings alone, the list reaches only the sessions that fetch server-managed settings.